Back from a holiday shutdown, the staff of a comic book writing app find a case from Anthropic already finished, though nobody remembers replying. They want to know how it ended.

The Safety Cases API, in beta as part of the Compliance API, records this. A closed Safety Case has `status.type` equal to `closed`, and `status.reason.type` gives the cause. Theirs reads:

```json
{ "status": { "type": "closed", "reason": { "type": "window_ended" } } }
```

`window_ended` means that no valid response reached Anthropic within 7 calendar days of the Safety Case's `created_at`. The two other documented reasons tell different stories: `responded` means Anthropic has the team's response, and `ended_by_anthropic` means Anthropic ended the Safety Case before those 7 days ran out. Anthropic can add close reasons, so code should accept unknown ones.